The legal sample tasks on Anthropic's Claude product overview page show three pieces of work on "Opus High." Claude researches case law, verifies the citations against CourtListener and drafts a memo. From documents tagged to a witness in Everlaw, it builds a chronology and a spreadsheet of deposition questions. Given an MSA (master services agreement) that came back, it redlines the contract against the company's playbook and flags the clauses that the playbook doesn't cover.